An engineer at a furniture retailer has a Claude Enterprise MCP tunnel running and wants staff to query the returns database from claude.ai. Adding the connector is an Owner's job, so the engineer hands over three things: the connector URL, the authentication settings to choose, and the OAuth client ID if there is one.

In claude.ai, the Owner opens **Organization settings > Connectors**, clicks **Add** or **Add connector**, and picks the custom connector option, choosing **Web** if a type is requested. Next come the URL, the name (checked or entered), and the authentication settings. The Owner leaves **Tunnel OAuth configuration** off and clicks **Add**.

This is the standard flow. If the OAuth authorization server is inside the retailer's network, or its source-IP allowlist blocks Anthropic, the engineer first works out which OAuth case applies, since some cases replace these steps.